# Lab exercise: measure one system prompt line

**Aim.** Learn whether an added instruction changes how Claude Opus 5.6 reasons under adaptive thinking, the mode in which Claude picks, request by request, whether to think and at what length. The exercise uses the Claude Messages API with `thinking` set to `{"type": "adaptive"}`.

**The change under test.** Add this line to the system prompt:

```text
This task involves multistep reasoning. Think carefully before responding.
```

**Steps.**

1. Draw a sample from your application's real traffic. The count has to be followed over many requests, since any single one may get no thinking block.
2. Send every request twice, once with the line and once without it. Do this before the change ships.
3. From each response, record the thinking count, which is nested in the usage object:

```json
{
  "usage": {
    "output_tokens": 505,
    "output_tokens_details": {
      "thinking_tokens": 163
    }
  }
}
```

4. Fill in the table.

| Measure | Without the line | With the line |
| --- | --- | --- |
| How often Claude thinks | | |
| Output tokens | | |
| Latency | | |
| Answer quality | | |

**A confound to remove.** Label any request in which `tool_choice` forces a tool call. Such a response begins with the call and contains no thinking, even though adaptive thinking is on, so it reveals nothing about your new line. Some models reject forced tool use altogether.

**Discussion.** Which field gave you the thinking count? (`usage.output_tokens_details.thinking_tokens`.) Would a rise in that number alone justify the change? It would not, because all four rows belong in the comparison.